What stays behind after a Claude Platform request that sends a JSON schema? Under the zero data retention (ZDR) terms, only the schema does, in a cache, for as long as 24 hours since it was last used. The prompt is not stored, and the output from Claude is not stored either. Covered Models are subject to restrictions. This arrangement holds for structured outputs and equally for tools marked `strict: true`, known as strict tool use, and the ZDR eligibility of both is labeled qualified.